`pulumi-best-practices` is a skill in the Pulumi plugin for Claude that is meant to be loaded when a user is writing, reviewing or debugging Pulumi TypeScript/Python programs. It also applies when the user asks about `Output<T>` or `apply()` usage, wants to create `ComponentResource` classes, or needs to refactor resources in a Pulumi program.